**Can I just pull Zoom's Meeting SDK from a public package manager like any other dependency?**

Only if it is a Web SDK. The Marketplace reference in the Zoom plugin, a partner-built Claude plugin in Anthropic's knowledge-work-plugins repository, flags this as important: the Zoom Meeting SDK and Video SDK must be downloaded from the Zoom App Marketplace (marketplace.zoom.us) after signing in. In its words, "They are not available on public package managers (except Web SDKs via npm)." A developer working with a Web SDK can therefore use npm. Anyone who needs another build of the Meeting SDK or Video SDK has to sign in to the Marketplace and download the package there.